**Auto mode on the Claude desktop app**

Auto mode is disabled by default on the Claude desktop app, according to Anthropic's March 24, 2026 announcement. Admins can toggle it on using Organization Settings -> Claude Code. Auto mode is the Claude Code permissions mode in which Claude makes permission decisions on the user's behalf, with safeguards monitoring actions before they run.